Nobody has to write a team's first CLAUDE.md from a blank page. Claude Code can draft this file, which holds the context Claude reads whenever a session begins, based on what it finds in the repository. The draft is meant to be edited down afterward rather than kept as generated. To get it, an engineer runs this command in the repo:

```
/init
```